Tool result clearing belongs to context editing, the Claude API feature with additional strategies for specialized context management. Its job is to clear old tool results in agentic workflows. A tool result is the output your application passes back to Claude after a tool use request, and it counts toward the context window as it is carried forward into later turns. The other context editing strategy, thinking block clearing, deals with thinking blocks instead.